**400: `Schema is too complex for compilation.`**

*Getting this from the Claude API on a structured outputs request. What does it mean, and what do I change?*

Your request went over the internal limits on compiled schema size. The API compiles the JSON schemas in a request, and this 400 error says that their combined complexity is more than can be compiled efficiently:

```
Schema is too complex for compilation.
```

"Combined" is the important word, so look at all the schemas in the request together, not just the largest one. The fix is to reduce schema complexity. Optional parameters, union types, nested objects, and the number of tools are the features to examine, since they interact to inflate the compiled result. The error can occur even when you meet the explicit limit on tools with `strict: true`.